**Someone on my team emailed an invite for a Claude Docs doc to a partner at another company. Can that partner's own Claude read it too, and is there a toggle just for that?**

Yes to the first, no to the second. A person invited by email to a doc made with Claude Docs can ask their own Claude to work on it, limited to the access they were given. Whatever their Claude reads becomes part of a chat in their account, and Claude may save short facts from it to their memory.

Team and Enterprise plans have no separate control for this. Turning off Email invitations outside your organization, in Organization settings > Artifacts, blocks both the invited people and their Claude from opening the doc.